**Does `/plugin-dev:create-plugin` automatically publish my plugin to a marketplace when it finishes?**

It doesn't describe automatic publishing. The marketplace step in Phase 8 of this Claude Code plugin-building workflow, part of Anthropic's plugin-dev plugin, applies only if you are publishing the plugin. In that case, Claude is told to do three things: show you how to add the plugin to marketplace.json, help you draft the marketplace description, and suggest a category and tags. Publishing also appears among the next steps in the final summary, where it is marked "if desired." The phase's output is a complete, documented plugin ready for use or publication.